The alts-brief skill in Anthropic's Claude for Financial Advisors plugin fixes the shape of Claude's chat reply after it writes an alternative-investments brief to a file. The reply leads with the brief's Executive Summary, a plain-English summary of two or three sentences. It then offers two to four directions to go deeper that the run can actually deliver, or fewer, or none, where no read of a platform returned positions. The position table and the flags stay in the file.